Customers of a translation agency sometimes write in to ask where their subtitles are, and only then does the developer discover that the agent stopped hours earlier. Old runs are also piling up untouched.

Webhooks are the monitoring tool recommended for sessions in Claude Managed Agents (beta, header `managed-agents-2026-04-01`). Set up an alert for three moments: when a session goes idle, when it reaches its budget, and when it terminates. After an idle alert, check why the session went idle before treating the job as finished.

The pile-up is a retention matter. Session transcripts persist until you delete them, so the agency should store the events it wants to keep in its own logs and then delete the sessions it no longer needs.